Having written the poll and cancel calls for a poetry-contest platform that has Claude comment on entries in bulk, a junior Go developer moves on to showing past jobs. Both earlier calls took a batch ID, so she is unsure which ID to pass this time, and how to write the numeric limit.

Listing covers many batches, so it takes no ID. In the Claude Go SDK, `ListAutoPaging` on `client.Messages.Batches`, the service for the Message Batches API, accepts two arguments: a context and an `anthropic.MessageBatchListParams` struct. The struct's `Limit` field is set through the `anthropic.Int` helper:

```go
iter := client.Messages.Batches.ListAutoPaging(ctx, anthropic.MessageBatchListParams{Limit: anthropic.Int(20)})
```

She then walks the iterator with `iter.Next()`, reads each batch from `iter.Current()`, and checks `iter.Err()` after the loop.